**Why delegated work does not pause the conversation**

A new backend hire, Wen, has changed no settings in Claude Code. She notices that when Claude hands a code search to a helper, her prompt comes straight back, and she wonders whether something went wrong.

This is the default for subagents, the specialized assistants to which Claude delegates tasks. With nothing configured, a subagent that Claude spawns from the main conversation starts in the background, meaning it runs concurrently while Wen continues working. The `web-fetch` subagent is excluded from this default.

Skills are a separate case. For a skill with `context: fork`, Claude Code follows its rules for running skills in a subagent instead of this default. That holds whether or not fork mode, a setting that is on by default in interactive sessions, is turned on.